**When Claude Code's `telemetry` mod sends nothing**

Claude Code's `telemetry` mod stays silent wherever the CLI's own analytics are off. That covers sessions under any of these variables:

```
DISABLE_TELEMETRY
CLAUDE_CODE_DISABLE_NONESSENTIAL_TRAFFIC
DO_NOT_TRACK
```

It also covers a test run, any third-party provider that the host does not manage (Bedrock, Vertex, Foundry and kin), a cloud gateway (identified by the environment's switch or the managed policy's login pins), and a deployment with its own OAuth URL.